Building a Zoom RTMS (Real-Time Media Streams) bot involves three jobs, and the RTMS bot guide in the partner-built Zoom plugin from Anthropic's knowledge-work-plugins repository assigns a skill to each. Receiving the `meeting.rtms_started` event falls to the webhooks skill. Connecting over WebSocket and processing media belongs to the rtms skill. Triggering the start of RTMS, a job that can be skipped when RTMS is started manually, goes to zoom-rest-api.